**What is the Samsara MCP plugin I keep seeing in the Claude marketplace?**

Samsara MCP is a plugin that connects Claude to your Samsara account. Its marketplace listing says it lets you run day-to-day fleet operations from one place, working from live Samsara data instead of exports and spreadsheets. In practice, you ask Claude a question about your fleet, and the answer is drawn from the live data in your Samsara account. The listing's tagline sums it up as "Ask Claude about your fleet and get answers from live Samsara data."